**Q: An artifact is an artifact, isn't it? If the Claude Enterprise BAA covers them in chat, I'd expect the same for ones we publish or make in Cowork.**

Coverage is narrower than that. In Claude Enterprise, Anthropic's Business Associate Agreement (BAA) makes Artifacts eligible only for artifacts in chat. Three kinds are left out:

- Published artifact pages
- Artifacts in Cowork (local mode)
- Artifacts in Code (local mode)

These are not covered even if they are accessible in your organization. For chat artifacts to be covered at all, the Primary Owner must have activated HIPAA compliance in organization settings under "Data and privacy" and accepted the BAA.